**Claude Platform on AWS: four families with on-demand compaction**

Claude Platform on AWS provides on-demand compaction in beta on the Messages API. A request with the `compaction` parameter and the `compact-2026-09-04` header returns a summary of the conversation in place of a reply. No Claude Mythos model is listed for this platform.

| Family | Versions |
| --- | --- |
| Claude Fable | 5.2, 5.1, 5 |
| Claude Opus | 5.6, 5.5, 5, 4.8, 4.7, 4.6 |
| Claude Sonnet | 5.6, 5.5, 5, 4.6 |
| Claude Haiku | 5.5 |